An event ticketing team watches its seat-assignment agent fire off four clicks and some typing in a single turn. Most of these groups close with a fresh look at the screen, but some do not, and the team wants one every time.

Several calls in one turn form a batch action of the computer use tool (`computer_toolset_20260801`). Claude, here Claude Opus 5.5 on the Claude API, typically finishes a batch with `screenshot`. To have every batch end that way, state it in the system prompt. In the Python SDK:

```python
response = client.messages.create(
    model="claude-opus-5-5",
    max_tokens=4096,
    system="End each group of actions with a screenshot so you can verify the result before continuing.",
    tools=[{"type": "computer_toolset_20260801"}],
    messages=messages,
)
```

Alternatively, the application can attach its own screenshot as an extra `image` block on the batch's last result.